**Q: What are my choices for configuring Claude's thinking in the Messages API, and what happens if I leave the setting out?**

The type that configures Claude's thinking is `ThinkingConfigParam`, and it takes one of four forms: `ThinkingConfigEnabled`, `ThinkingConfigDisabled`, `ThinkingConfigBetweenTools` or `ThinkingConfigAdaptive`.

No single answer covers the omitted case. What happens when you leave out `thinking` depends on the model, and so does the set of `type` values that are accepted. A form that appears in the union is therefore not guaranteed to work with the model you chose. Anthropic's thinking documentation describes each model's behavior, so check it for the model that you are calling.